A network engineer at a university runs a gateway that demands a certificate from each connecting machine, and the gateway's own certificate was issued by the university's internal authority. She is writing the corporate launcher that starts Claude Code for Code sessions in Claude Desktop on 3P, and on macOS it wraps Claude Code in the university's own sandbox.

A launcher with its own sandbox passes certificates as files. Because the gateway asks for a client certificate, the launcher exports `CLAUDE_CODE_CLIENT_CERT` and `CLAUDE_CODE_CLIENT_KEY`. Because the certificate authority belongs to the organization, it also exports `NODE_EXTRA_CA_CERTS`. Each variable is needed only where its condition applies.

Her first idea, one certificate shared across the whole department, is the wrong choice. Commands that Claude runs can read these files, so each client certificate should belong to a single device or a single user.